**Making an MCP server findable in Claude**

Hosting an MCP server at a public HTTPS URL lets people add that URL as a connector on claude.ai, in Cowork, or in the Claude desktop and mobile apps. For people to find the server in Claude, the developer takes a further step and submits it for review, for publication in the directory. A server that lets anyone call its tools needs sign-in added before real users connect to it.